**Sent `user.interrupt` to a Managed Agents session stopped at its budget. No error, but nothing in the event list. Dropped?**

It was accepted. In Claude Managed Agents (beta), when a session is paused at its budget, with all threads paused at the spend cap, a `user.interrupt` goes through but never shows up in the event list. It stops no thread either, since each one has already paused.

The interrupt can still have an effect if the session has open workflow runs: it can pause them, just as an interrupt sent at any other moment can. A run paused that way doesn't resume when you later change or remove the budget. It needs the budget update first, then a `user.message` asking the agent to continue its runs.